**The `admin-ip-allowlist-2026-10-22` beta header**

`admin-ip-allowlist-2026-10-22` is the `anthropic-beta` header value required by the Claude API's Replace IP Allowlist endpoint, `POST /v1/organizations/ip_allowlist`, which overwrites an organization's list of allowed IP ranges. Every request must include it:

```
anthropic-beta: admin-ip-allowlist-2026-10-22
```

Leaving the header out produces a `404`. The same `404` comes back when the header is present but the organization is not enabled for this beta.